**`NewToolRunner` returns a single value**

`NewToolRunner` lives in the client's beta namespace, `client.Beta.Messages`, in the Anthropic Go SDK. It takes a slice of `anthropic.BetaTool` and an `anthropic.BetaToolRunnerParams` value, and it returns only the runner, with no error. Creating the runner and running the tool use loop are separate steps: the loop is run afterwards with a call such as `RunToCompletion`.

```go
runner := client.Beta.Messages.NewToolRunner(
    []anthropic.BetaTool{weatherTool},
    anthropic.BetaToolRunnerParams{BetaMessageNewParams: params, MaxIterations: 5},
)
message, err := runner.RunToCompletion(ctx)
```

In this snippet `params` is an `anthropic.BetaMessageNewParams` holding the request.